**Which Grain tools list or pull up meetings in Claude?**

Grain, the meeting transcription tool in the Claude marketplace, lists five tools for listing and retrieving meetings:

- `list_meetings`
- `list_attended_meetings`
- `fetch_meeting`
- `fetch_meeting_notes`
- `fetch_meeting_transcript`

Two of them begin with `list_` and three begin with `fetch_`. The names separate meetings in general from attended meetings, and they give notes and transcripts their own tools apart from `fetch_meeting`. Notes and transcripts are also two of the three parts of what Grain's listing calls its "AI Meeting Data Layer", the third being enriched context.